Anthropic's guide "Claude for the financial industry" says most financial services firms run more than one Claude product, and it pairs each product with a use. Claude is for chat and research. Claude Cowork is for project-level work across files and apps. Claude Code serves quantitative and engineering teams. Claude for Microsoft 365 covers the hours spent in Excel, PowerPoint, and Word. The Claude Platform and Claude Managed Agents are for building and deploying custom applications on Claude.